Users of an MCP connector may not see the **How do you want to sign in?** dialog box the moment its Claude sign-in option goes live; the rollout happens within about 2 hours. A developer tracks the submitted option, part of the signing in with Claude beta, by opening the OAuth app in the Claude Console and checking **Connectors** on the **Settings** tab. The 2-hour window is counted from the point when the connector's status there shows **Live**.